Linked billing, in beta on the Claude API, can't charge every request to a customer's Claude organization. Certain customer organizations can't be billed this way, such as those billed through a cloud marketplace (AWS, Google Cloud, or Azure). Certain endpoints can't bill a customer either, including Message Batches and Claude Managed Agents. In both situations the developer serves the request by sending it as one that the developer pays for, which isn't possible if Anthropic has limited the developer's organization to billing customers.